A handoff note or decision sent partway through a Claude Messages API conversation may go unheeded if it arrives with no lead-in. A first line that introduces the text addresses this. Relayed user input opens with "The user sent the following message while you were working." and application text opens with "This app received the following while you were working." The advice covers mid-conversation system messages (`role: "system"` in `messages`) sent to Claude Opus 5.6.